# Design note: dangerous deletions in `-p` runs and Agent SDK sessions

**Context.** Our cleanup job runs Claude Code non-interactively, through a `-p` run or an Agent SDK session. Neither has the terminal's permission prompt, so we need to know who rules on a critical-path removal, meaning an `rm` that Claude Code treats as dangerous, such as `rm -rf ~` or `rm -rf "$DIR"/*`.

**Option 1: `bypassPermissions`, in isolated containers and VMs only.** By default the decision goes to our `--permission-prompt-tool` or our `canUseTool` callback. If we supply neither, or run under `--permission-prompts none`, Claude Code denies the removal unless a `PermissionRequest` hook allows it.

**Option 2: `auto`.** In certain `auto` sessions the classifier model can approve or block some critical-path commands whose target can't be checked in advance, `rm -rf "$DIR"/*` being the typical case. What it leaves undecided takes the mode's default, which for `-p` and Agent SDK sessions is denial in v2.1.281 and later. An ask rule or a `PermissionRequest` hook can alter defaults in some permission modes.

**Option 3: `auto` with `CLAUDE_CODE_DISABLE_DANGEROUS_RM_TIMEOUT` set to `1`.** The classifier then decides in `-p` runs and Agent SDK sessions, as well as in the terminal and the VS Code chat panel. We would set it in the launching shell or the SDK's `env` option, because a Claude Code settings file is the wrong place for it.

**Decision.** We want our own code to judge each removal, so we take option 1 with a `canUseTool` callback. When a removal is denied, an engineer can read the entire command and run it from a shell.